**Ticket to the platform team: cluster details needed for Claude API federation**

**Requester:** inference application team
**Cluster:** on-premise kubeadm, issuer not reachable from the public internet

We are setting up Workload Identity Federation (WIF) so that our pods can authenticate to the Claude API with cluster-signed tokens. We have no direct access to the API server configuration and need your help with four items.

1. **Confirm the issuer flag.** WIF needs `--service-account-issuer` configured on kube-apiserver. Most distributions set it by default, and kubeadm clusters typically use `https://kubernetes.default.svc.cluster.local`. Please tell us our actual value.

2. **Send the issuer URL that the cluster reports.** The API server acts as the OIDC issuer, and its discovery document holds the URL:

   ```bash
   kubectl get --raw /.well-known/openid-configuration | jq -r .issuer
   ```

   If this cluster runs SPIRE, say so. The issuer is then the SPIRE OIDC Discovery Provider, and we would switch to the WIF with SPIFFE setup.

3. **Send the JWKS, the cluster's public signing keys.** Because the issuer is private, we will register the keys in `inline` mode. Run this from inside the cluster:

   ```bash
   kubectl get --raw /openid/v1/jwks
   ```

   Send the whole output. We will copy only the contents of the `keys` array into `jwks.keys` and drop the outer `{"keys": [...]}` wrapper.

4. **Notify us of signing key rotation.** Keeping inline keys current is our responsibility. The service account signing key rarely rotates, typically only during cluster upgrades, but once it does, token exchanges fail with a signature error until we push the new JWKS.

On our side, we will create the federation issuer, the Anthropic service account and the federation rule. Our lead already has permission to create all three in the Claude Console for our Anthropic organization.